Over half of the Fortune 500 trust one Chicago-based event platform, by that company's own claim in its Claude marketplace listing. The same listing credits the product with three features: enterprise-grade security, robust branding controls and bidirectional integrations. The company making these claims is RSVPify, which has its headquarters in Chicago, Illinois, and directs readers to rsvpify.com to learn more.